An engineer building a logistics routing agent wants a fast model to get occasional planning help from a stronger one. While choosing the stronger model, he wonders whether the choice changes how long data must be retained.

The beta advisor tool pairs an executor model, which does the task, with an advisor model, which supplies guidance. The tool is eligible for zero data retention (ZDR), but restrictions apply to Covered Models. Covered Models, such as Claude Opus 5.6, require 30-day data retention unless the organization qualifies to use them with ZDR. That requirement also holds when the Covered Model serves as the advisor, and the request fails if the organization or workspace doesn't meet it.

The engineer should check his retention setup before picking Claude Opus 5.6. If he can't meet the requirement, Claude Opus 5.5 is not a Covered Model and can advise the same executors.